In the sandbox code of a documentation-hosting tool, one script posts to a URL containing `/v1/claude_code/routines/`. The developer is tempted to replay that request once, just to see whose token it carries.

That request should not be sent. A token used with such a URL is a Claude Code routine token, and a valid request starts a real run.

When migrating a `limited` cloud sandbox in Claude Managed Agents (beta), the owner can be found without any call. The token belongs to the claude.ai organization that owns the routine. The developer can switch to that organization and read the **Organization ID** under claude.ai > Settings > Account, or ask the routine's owner. That ID is compared with the ID of the organization running the session.

Being on the trusted organizations list changes nothing here: a routine token from a trusted organization is still treated as another organization's key.